A release manager named Tomás keeps a checklist for every launch: add a switch for the new feature, decide who sees it, check what value a given user gets, and retire the switch once it is no longer needed. He wonders whether an assistant in his editor can reach the system where those switches live.

The Confidence plugin for Claude Code can. It connects to the Spotify Confidence platform via MCP servers, which are the connections that supply its tools. Those tools cover six actions on feature flags, the switches on Tomás's list: create, list, update, resolve, target and archive. His checklist maps onto them closely. He creates the flag, targets it, resolves its value, and archives it at the end. A request such as "create a feature flag for the new checkout flow" starts the first item.